Two Claude options appear on Google Cloud, and a bakery wholesaler's developer can't tell which suits an agent that reviews photos of custom cake orders hosted at web addresses. For image input, the two differ.

| | Claude Models on Google Cloud (Anthropic managed) | Claude Models on Google Cloud (Google managed) |
| --- | --- | --- |
| APIs listed for vision | Messages API, Managed Agents | Messages API only |
| Models | All | All |
| Image sources | No noted restriction | Base64 only |
| Request size | No noted restriction | Lower limit than the Claude API's |

The Anthropic managed offering has the same vision availability as the Claude API, so it fits a design built on Claude Managed Agents and linked photos. Choosing the Google managed offering would mean using the Messages API, embedding each cake photo as base64 in the request body, and keeping requests smaller.